**Configuring Foundry access in Ruby through environment variables**

Two environment variables can supply the settings for calling Claude in Microsoft Foundry from the Anthropic Ruby SDK. `ANTHROPIC_FOUNDRY_RESOURCE` provides the default resource, and `ANTHROPIC_FOUNDRY_API_KEY` provides the default key. Both values can be passed explicitly instead, as the `resource` and `api_key` arguments of `Anthropic::FoundryClient.new`. Your Foundry deployment's name is set separately, as `model` on each `messages.create` call.

```ruby
anthropic = Anthropic::FoundryClient.new(
  resource: "example-resource", # defaults to ENV["ANTHROPIC_FOUNDRY_RESOURCE"]
  api_key: "my-foundry-api-key" # defaults to ENV["ANTHROPIC_FOUNDRY_API_KEY"]
)

anthropic.messages.create(
  model: "claude-sonnet-5-6", # deployment name
  max_tokens: 1024,
  messages: [{role: "user", content: "Hello, Claude"}]
)
```